Claude Sonnet 5.6, Claude Opus 5.6 and Claude Opus 5.5 keep thinking on for every request. In the Anthropic Ruby SDK there are two equivalent ways to call them: leave `thinking` out, or pass `{ type: "adaptive" }`. Two other settings fail with a 400: `{ type: "disabled" }`, whatever the effort level, and a thinking budget. Depth is adjusted through `output_config.effort`.

```ruby
# No thinking argument: same as thinking: { type: "adaptive" }
client.messages.create(
  model: :"claude-opus-5-6",
  max_tokens: 16000,
  messages: [{ role: "user", content: "Solve: 27 * 453" }]
)
```